**Q: I went to take away someone's Primary Owner role in Claude for Government and got a warning about them possibly moving to a different organization. I only wanted to change the role. What's that about?**

The warning describes a possible side effect of the role change. Once a person's Primary Owner role is removed, routing rules can move that person to another organization. Claude for Government release 2026.11.19.1 added this warning, and it appears before the role is removed so that you know in advance. If you want the person to stay in their current organization, look at how your routing rules apply to them before you go ahead with the removal.